**How to turn on eager input streaming in each Claude SDK**

Eager input streaming makes the Claude API send a tool's input fragments as they are generated instead of buffering and validating each parameter first. It is set per user-defined tool and matters only on streamed requests.

**Step 1: set the flag.** With the Python tool runner (beta), pass it to the decorator:

```python
@beta_tool(eager_input_streaming=True)
def write_file(path: str, contents: str) -> str:
    """Write text to a file"""
    ...
```

In TypeScript, `betaZodTool()` and `betaTool()` accept `eager_input_streaming` as an option from `@anthropic-ai/sdk` 0.136.0 onward. Earlier versions need a spread:

```typescript
const tool = { ...betaZodTool({...}), eager_input_streaming: true }
```

Go, Java, Ruby, C# and PHP expose the setting as a field on the tool param type. Depending on the language, it is written `EagerInputStreaming`, `.eagerInputStreaming(true)`, `'eagerInputStreaming' => true` or `eager_input_streaming:`. A Ruby `BaseTool` subclass declares `tool_options eager_input_streaming: true`.

**Step 2: find out who validates the input.** The parsed input has to be checked against the tool's schema before the tool acts on it, and the helpers differ:

| Tool helper | Treatment of bad input |
| --- | --- |
| TypeScript `betaZodTool` | Validates with Zod; `run` is never called on failure |
| Python `@beta_tool`, typed parameters | Validates; `run` is never called on failure |
| Java annotated classes, Go struct tags, Ruby `BaseTool` | A missing required field gets through |
| TypeScript `betaTool()`, PHP `BetaRunnableTool` | `run` receives whatever was parsed |

**Step 3: close the gap.** For the last two rows, add schema validation inside `run`. If that is not practical for a given tool, leave `eager_input_streaming` off for it.